# Code review: switching a Managed Agents environment from `cloud` to `self_hosted`

The pull request moves a Claude Managed Agents (beta) project to a sandbox that the team runs itself. Its only code change creates the new environment with the Python SDK:

```python
import anthropic

client = anthropic.Anthropic()

environment = client.beta.environments.create(
    name="self-hosted", config={"type": "self_hosted"}
)
```

The description says: "Sessions keep their `github_repository` resource, their memory store and their vault `environment_variable` credential. Our firewall will now govern all web access."

**Reviewer comments**

The call is correct, and `{"type": "self_hosted"}` is the whole config. The description makes four assumptions that need attention.

1. *Repository.* Anthropic mounts `github_repository` and `file` resources only into `cloud` containers. Please pass a pointer with `sessions.create(metadata={...})` and make our orchestrator clone the repository before dispatch.

2. *Vault credential.* In `cloud`, the `environment_variable` secret is swapped in at Anthropic-managed egress. Egress is ours after this change, so no place exists for that swap, and the credential type is not yet supported on self-hosted. Replace it with MCP credentials or a host-side custom tool.

3. *Web access.* The firewall covers the sandbox's own traffic. It does not cover `web_search` or `web_fetch`, which run on Anthropic's servers in both environment types. Disable them, or give each one `allowed_domains` or `blocked_domains`.

4. *Memory store.* This can stay if the SDK's `EnvironmentWorker` runs the sandbox, but it behaves differently. In `cloud`, Anthropic provides a live FUSE mount at `/mnt/memory/<name>/`. The worker instead downloads a copy to `/mnt/memory/<store-name>/` and syncs it on an interval. On Claude Platform on AWS or Claude Models on Google Cloud (Anthropic managed), self-hosted sessions cannot use the store at all.